**Pinning a background session in `claude agents` means Claude Code will never shut it down, correct?**

Not quite. A pinned session is protected, but it can still be shed. Claude Code 2.1.147 gave pinned background sessions three behaviors: they stay alive when idle, they are restarted in place to apply Claude Code updates, and under memory pressure they are shed only after non-pinned sessions. Pinning therefore puts a session behind the non-pinned ones when memory runs short. To pin a background session, press `Ctrl+T` in `claude agents`.